Elena manages identity for an engineering department. She wants to know whose standing an unattended agent carries when it calls Sentry, and whether the way it presents its token can be changed.

The Sentry autofix quickstart in anthropics/claude-quickstarts stores its Sentry credential in an Anthropic vault. The vault presents every MCP credential, `mcp_oauth` and `static_bearer` alike, the same way:

```
Authorization: Bearer <token>
```

Neither credential type has a field for a different scheme. On Sentry's hosted MCP server, `Bearer` means a token minted by the server's own OAuth flow. That token is bound to the user who approved it and inherits that user's standing in the organization: SSO link, 2FA and membership. Organizations with enforced SSO or similar identity policies can reject such tokens on every API call.